A developer named Lukas kept a vulnerability scan of his prototype repository to himself. To his surprise, a colleague from the central security group mentions one of its findings over lunch, even though she has no access to that repository on GitHub.

The explanation lies in how Claude Security, in beta for Claude Enterprise plans, treats projects moved from the earlier version that was retired on November 23, 2026. Members with the "View all projects" permission can see moved projects that were private before, along with their findings, even for repositories they can't access on GitHub. His colleague holds that permission.

If Lukas wants to know who else can see the project, the person to ask is an admin. In Claude Security, admins decide with RBAC (role-based access control) who can view, triage, or manage all projects.